**Q: I'd rather not assemble all the pieces from notebook cells. Does Anthropic have a full working example of a talking assistant with Claude and ElevenLabs?**

Yes. The Claude Cookbook provides the Python script `stream_voice_assistant_websocket.py`, a complete conversational voice assistant that the Cookbook describes as production-ready. It accompanies the notebook "Low latency voice assistant with ElevenLabs" and includes:

- Microphone recording with Enter-to-stop control
- ElevenLabs speech-to-text transcription
- Claude streaming with conversation history
- WebSocket-based text-to-speech (TTS) with minimal latency
- A custom audio queue for gapless playback
- A continuous conversation loop

The script shows how the notebook's streaming optimizations carry over to a real application with production-quality audio handling.